One failure of Create Workspace in the Claude API leaves a Workspace behind and must not be retried. In this case `POST /v1/organizations/workspaces` has already made the Workspace, yet part of the request either did not apply or might not have applied. Instead of repeating the create call, follow the error's `message`, which explains how to handle the Workspace identified by `workspace_id`. The status is 503 and the code is `workspace_created_incomplete`.